Chunking, in Claude API citations, is the division of a document into the pieces that can be cited, and it varies by document type. For plain text, the split into sentences happens automatically. For a PDF there are two steps: the API extracts the text, then breaks that text into sentences. Custom content gets no additional chunking, so the text blocks that the developer supplies stay as they were sent.